Claude Tag, Claude working in Slack, uses different permissions depending on the conversation. In channels and group DMs it acts through its own service accounts. In one-to-one direct messages it uses the asker's own claude.ai account; someone who hasn't connected a Claude account gets Claude Tag's own accounts for a limited time. In a channel or group DM, the asker's own connectors can also serve their own request after they allow it, and that work is recorded under their name.